**Q: We just got our MCP tunnel running on Kubernetes, and my lead asked what happens if credentials leak. I assumed Anthropic only explains installation and we're on our own for the rest. True?**

No. For MCP tunnels on Claude Platform (research preview), Anthropic publishes security guidance on three topics: hardening, credential rotation, and breach response. Your lead's leak scenario points to the last two. The guidance is at https://platform.claude.com/docs/en/agents-and-tools/mcp-tunnels/security.

The Anthropic Helm chart has related controls. Ingress to the proxy pod is denied by default, and `networkPolicy.egress.enabled: true` restricts egress once you populate `networkPolicy.egress.mcpServers`. With programmatic access, where the chart's setup component authenticates through Workload Identity Federation, you rotate the tunnel token by incrementing `tunnel.tokenVersion` in `values.yaml` and upgrading with `--set setup.force=true`.